The AI Fluency Framework, introduced in the Claude Academy course "AI Fluency for creative work", defines AI fluency as the ability to interact with AI systems in ways that are effective, efficient, ethical, and safe. It divides that ability into four interconnected competencies: Delegation, Description, Discernment, and Diligence. These competencies form what the framework calls the Two Nested Loops.